Samir's thesis sits between medicine and another field, and he worries that a review drawn from one database will miss part of the conversation. He has PubMed connected to Claude and has been running separate searches elsewhere by hand, then pasting the results into the chat.

PubMed is the required connection in Claude Academy's literature review workflow, but it need not be the only one. For databases beyond PubMed, users can check the directory for more connectors. A connector links Claude to an outside tool, the way the PubMed connection lets Claude search the full PubMed database. Samir's next step is to look through the directory for a connector that covers the database he has been searching manually and, if he finds one, connect it to Claude.